**Q: I told Claude "my Agent Skill isn't working, fix it." What would a more useful message look like?**

Include two things: the current `SKILL.md` (the Skill's main instruction file) and a specific description of what you saw. Send them to Claude A, the instance that helps refine the Skill, and report on Claude B, the instance that used the Skill for real work. A good example: "I noticed Claude B forgot to filter test accounts when I asked for a regional report. The Skill mentions filtering, but maybe it's not prominent enough?" That message names the request, the miss and a possible cause. Review what Claude A recommends, apply the refinements, and test with Claude B on similar requests.